**I just installed the commercial-legal plugin from claude-for-legal and want to poke around first. I think I can skip the playbook questions during setup and the reviews will still run. Is that right?**

Yes. Part 2 of the plugin's cold-start interview, the first-run setup conversation, builds the playbook of your team's contract positions and fallbacks. It takes about 3-4 minutes and is optional. If you skip it, the review skills use defaults and tell you when they hit a position you haven't set. The cost of skipping is generic review. With a playbook in place, the review skills (vendor-agreement-review, NDA triage, SaaS MSA review) know your own positions and fallbacks, which the interview script says makes them "much better."